`session.status_terminated` is the Claude Managed Agents (beta) webhook that reports a session terminating. A companion webhook, `session.budget_reached`, reports a session reaching a budget. Both belong among the subscriptions that tell you a session needs attention. As with every Managed Agents webhook, verify the signature on each delivery, and keep in mind that a delivery can be missed.